Priya, a developer at a wealth management firm, finds a confusing instruction in a plugin her advisors want to use. She plans to report it on GitHub, send a fix, and wait for a reply before the rollout.

She should not plan around that reply. Anthropic labels the Claude for Financial Advisors repository, anthropics/claude-for-financial-advisors, a reference implementation. It is not actively maintained or monitored, and it is not accepting contributions. Issues and pull requests may not receive a response, and the project is provided AS IS, without warranty.

If Priya needs the change, the repository points to another route: its CONTRIBUTING.md file describes how the plugin is put together and the design rules to keep for anyone who forks or adapts it.